**Q: Some of our people have the combined Chat and Cowork experience switched on. Is their skill use one blended number in the analytics?**

No, it is split in two. In rows from the Claude API's Get Skill Usage endpoint (`GET /v1/organizations/analytics/skills`), `chat_cowork_unified_metrics` covers use while members had Chat and Cowork unified (Cowork's features inside claude.ai chat) turned on:

```json
{
  "chat_cowork_unified_metrics": {
    "chat": { "distinct_conversation_skill_used_count": 0 },
    "sessions": { "distinct_session_skill_used_count": 0 }
  }
}
```

The `chat` part counts chat conversations, and `sessions` counts Cowork sessions. Both counts are approximate (typical error <2%) in date-range mode and are null where a distinct count cannot be computed. The whole object is omitted where Chat and Cowork unified is not available. You need a Claude Enterprise plan and a key with the `read:analytics` scope.